**The `plugin-authoring` skill in Claude Code**

`plugin-authoring` is a skill built into Claude Code. Version 2.1.290, released October 5, 2026, improved it for people who make mods, which are plugins that modify deeper behavior in Claude Code. With the update, Claude gave the one command that another person runs to install the mod, and it wrote that command in the install section of a README.